**`BetaSkill` renamed, and Skill deletion widened**

`BetaSkill`, the beta Messages type for the container Skill reference, was renamed `BetaContainerSkill` in the Claude SDK releases of August 27, 2026. The same releases changed deletion, so that this call removes a Skill together with all of its versions:

```
client.beta.skills.delete()
```

The versions involved were Python SDK 1.2.0, TypeScript SDK 0.122.0, Go SDK 1.68.0, Java SDK 2.59.0, Ruby SDK 1.67.0, and C# SDK 12.44.0.